**Q: I'm curious how the Filevine integration actually talks to Claude under the hood. Is it an MCP server, like I've heard?**

It is. The Filevine API Connector, listed in the Claude marketplace, gives Claude access to the Filevine API by way of an MCP server. The server stands between Claude and the Filevine API, and the connector's listed tools, such as `get_fv_app_Documents` and `get_fv_app_Contacts`, are named Filevine operations. The result for users, as the listing describes it, is that they can interact with Filevine directly from Claude.